# How to Choose Safety Features for a Product on Anthropic's API That Serves Minors

When minors will interact directly with a product that incorporates Anthropic's API, the organization behind it should add safety features of its own. Anthropic's guidelines for organizations serving minors name four example measures. The list is not exhaustive, so a team may adopt other measures that suit its product. One way to proceed is to take the four examples in turn and ask what each would do in the product at hand.

**Step 1: Control who gets in.** Age verification systems serve to ensure that only the intended users can access the product. Decide who the product is meant for, and then consider how to confirm that users belong to that group.

**Step 2: Screen the content.** Content moderation and filtering exist to block material that is inappropriate or harmful.

**Step 3: Watch for problems.** Monitoring and reporting mechanisms let the organization identify potential issues and address them. Filtering aims to stop bad content, while monitoring and reporting bring potential issues to the organization's attention.

**Step 4: Teach the users.** Educational resources and guidance, written for minors, explain how to use the product safely and responsibly.

**Step 5: Look for gaps.** Because these four measures are examples and not a closed set, finish by asking which risks in this particular product remain uncovered, and add features that address them.

The four measures work at different points. Age verification acts at the entrance, moderation acts on the content, monitoring and reporting act on issues that arise, and education prepares the child who uses the product.